`create`, `list`, and `retrieve` on the Python SDK's `client.beta.organization.claude_tag.bundles.domains` differ in their first positional argument. For `create` and `list`, it is the Claude Tag Bundle's `capp_` ID. For `retrieve`, which reads one domain entry (a host allow or block rule), it is the entry's `apr_` ID, with the Bundle passed as `bundle_id`.

```python
client = anthropic.Anthropic()
domains = client.beta.organization.claude_tag.bundles.domains

domains.list("capp_011CZkZjLP1cWxj5EtMmdgbq")
domains.retrieve(
    "apr_01Tk7mWb4XcQ9dF2yLs8Vn3e",
    bundle_id="capp_011CZkZjLP1cWxj5EtMmdgbq",
)
```

These methods call the beta Claude Tag API, for Claude Enterprise organizations only.